# Search checklist: old identifiers to find in C#, Go and Java code

Run these searches after moving to the Claude API SDK versions for API version `2026-10-21` (C# `Anthropic` v13, Go v2, Java v3). They cover names that changed when `MessageParam`, the request message type, was split into one type per role.

| SDK | Search for | Replace with |
| --- | --- | --- |
| C# v13 | `MessageParamContent` | `MessageContentParam` |
| C# v13 | `BetaMessageParamContent` | `BetaMessageContentParam` |
| Go v2 | `BetaMessageParamClearAt` (type and constants) | Names starting with `BetaSystemMessageParamClearAt` |
| Java v3 | `MessageParam.Content` | Top-level `MessageContentParam` |
| Java v3 | `MessageParam.builder()`, `toBuilder()` on a message | `ofUser`, `ofAssistant` or `ofSystem` |
| Java v3 | `addUserMessageOfBlockParams` | `addUserMessageOfContentBlockParams` |
| Java v3 | `addAssistantMessageOfBlockParams` | `addAssistantMessageOfContentBlockParams` |
| Java v3 | `addSystemMessageOfBlockParams` | `addSystemMessageOfBlocks` |

**Java builders.** The three `add…` renames apply to the builders of `MessageCreateParams`, `StructuredMessageCreateParams`, `MessageCountTokensParams` and `BatchCreateParams.Request.Params`. The v2 beta spellings end in `OfBetaContentBlockParams` and map to the same v3 names.

**Java content class.** Look for `ofBlockParams`, `blockParams()`, `isBlockParams()`, `asBlockParams()` and the visitor's `visitBlockParams`. In each, `BlockParams` (or `BetaContentBlockParams` in beta) becomes `ContentBlockParams`.

**Java factories.** `MessageParam` and `BetaMessageParam` are unions of three classes in v3, so a builder chain shrinks to one call:

```java
MessageParam message = MessageParam.ofUser("Hello, Claude");
```

**`ClearAt` and `OutputConfig`.** A rename doesn't fix these hits. In C# v13 the two members exist on `BetaSystemMessageParam` only, and in Go v2 they moved there from `BetaMessageParam`. Check the role of every message that sets or reads them.